**A colleague sent me the application ID of our gateway's Entra app registration and said "use that as the scope." Is the bare ID enough for self-hosted Claude Managed Agents?**

Almost: it needs `/.default` on the end. The scope is either the application ID URI or the application ID of the gateway's app registration, followed by `/.default`.

```yaml
inference:
  provider: gateway
  credentials:
    supplier: azure
    azure:
      scope: "<application-id>/.default"
```

With `inference.credentials.supplier: azure`, the server authenticates to the model gateway using Microsoft Entra ID tokens issued to its own Azure identity, and it requests those tokens for this scope. `inference.credentials.azure.scope` (`CMA_INFERENCE__CREDENTIALS__AZURE__SCOPE`) has no default and is required with that supplier. Both settings apply only when `inference.provider` is `gateway`.